**The XML agent in the Claude Cookbook LangChain RAG tutorial**

The XML agent is the LangChain agent type chosen in the Claude Cookbook tutorial "Claude RAG agents with LangChain v1", published March 14, 2024 and written in Python against langchain 0.1.11 and langchain-anthropic 0.1.4. It drives a retrieval-augmented generation (RAG) agent, which looks up knowledge before answering, with `claude-opus-5-5` as the LLM. According to the tutorial, this agent type is built primarily to support Anthropic models. Typical ReAct agents produce a much different format, one that the tutorial describes as not as well supported by Anthropic models.